The Activity Feed of the Compliance API captures changes to the Claude Console setting **Allow API keys to perform sensitive actions**, which decides whether API keys may send sensitive Admin API requests. Each change shows up in `claude_organization_settings_updated`, as an update named `api_key_sensitive_actions_enabled`. Since the setting widens what a leaked key can do, that entry marks a shift in the organization's exposure.